An application that needs to know whether a Claude Managed Agents dream (the research-preview memory curation job) has ended checks for three terminal states. Success shows as `completed`, at which point the new memory store is found in `outputs`. An error ending shows as `failed`, and a cancellation shows as `canceled`. Before any of these, a freshly created, queued dream reads `pending`, and one whose pipeline is at work reads `running` while its `usage` figures change. All five values appear in the dream's `status` field.